**Which MCP server wins a name collision**

Two MCP servers can carry the same name in a TypeScript Agent SDK session: one from an installation scope like `.mcp.json`, and one stdio, HTTP or SSE server supplied by the app. The app's server provides the tools for that name. On Claude Code releases older than v2.1.305, a plugin reload by the app could swap them, dropping the app's connection in favor of the installation-scope server. This precedence applies to servers handed to `setMcpServers()`.